Two project conditions kept Claude Code from downloading a plugin at startup as of December 16, 2026, even though the plugin appeared in your personal `enabledPlugins` list. Either the project alone declared the marketplace that offers the plugin, or the project set custom environment variables. Version 2.1.349 introduced this behavior, and the way to get the plugin in either situation was to run `claude plugin install` yourself.